Always work on a backup copy and leave the original presentation unedited: this rule applies whenever slide XML is changed directly under the Pitch Agent's pitch-deck skill. A whole file can be corrupted by invalid XML or a missing relationship, since PowerPoint's XML depends on relationship files and content types, and each slide requires unique shape IDs. The rule and its reasons are set out under "XML Editing Risks" in the PowerPoint XML Reference of anthropics/financial-services.